**Style briefing: brevity in lesson-plan documents**

The output contract of Anthropic's `k12-lesson-plan-creation` skill, a file named `references/output.md` in the anthropics/k12-teacher-skills repository, treats brevity as a hard requirement for every document in a lesson package. The aim is text that is clear, brief and easy to skim, containing what a teacher needs to teach the lesson and omitting what merely demonstrates rigor.

*Prose.* No paragraph runs longer than 3 sentences. A section that passes about half a page of continuous prose must be restructured. Headings use sentence case, and each instruction lives in exactly one place.

*Bullets.* A bullet is a fragment carrying one idea in about 15 words or fewer, and clauses are never chained with semicolons.

*Parallel variants.* Per-group supports, per-phase differentiation and tiered look-fors are variants of one idea, so they sit side by side where a teacher can compare them. Each gets about 25 words or fewer. They never appear as back-to-back multi-sentence paragraphs.

*Emphasis.* Highlighting is reserved for the few moments a teacher must not miss: a warning such as "do not resolve the debate yet", a collect-before-moving-on, or the one make-or-break move of a phase. The contract gives its reason in one line: "A page where everything is emphasized highlights nothing."

*Standards.* The academic standard is quoted verbatim exactly once. Every other mention, including prerequisite grounding and forward connections, uses the standard's code plus a gist of ten words or fewer, and the full text is never pasted in again.